During an incident, site reliability engineer Akua asks Claude Code to pull logs through her team's MCP log server. The call succeeds, but the 80,000-character result ends up in a file. She raises the token limit for tool responses, tries again, and sees the same thing.

Claude Code is applying a separate rule. A successful text result longer than 50,000 characters is saved to a file when it comes from an MCP tool that lacks the `anthropic/maxResultSizeChars` annotation. This happens regardless of `MAX_MCP_OUTPUT_TOKENS`, the variable that caps tokens in MCP tool responses (default 25000), so no value of it changes the outcome.

Akua has two routes. She can narrow the query so the text stays within 50,000 characters, or the server's maintainers can declare `anthropic/maxResultSizeChars` on the tool, whose text content then follows that character limit instead.